An event planner keeps her venue documents and task lists in a Wyatt workspace, and she uses Claude to think through each week's schedule. She is tired of copying material from one place to the other and wonders whether Claude can work with that workspace directly.

The Claude marketplace lists a plugin named Wyatt for this purpose. According to its listing, the plugin connects Claude to a user's Wyatt workspace so that the user can work with four kinds of things: documents, tasks, context, and background agents. Her venue files and task lists fall under the first two.

To find it, she opens the listing at https://claude.com/marketplace/plugins/wyatt. The page marks the Wyatt plugin as "Anthropic verified" and describes it in one line: "Connect Claude to your Wyatt workspace to work with documents, tasks, context, and background agents."